A session already exists and should now start building a Costco DCF model, with up to five iterations against markdown criteria stored in the string `RUBRIC`. One event covers it, since the agent starts working on receipt without waiting for a user message event. In Claude Managed Agents (beta) that event is `user.define_outcome`, and the Python SDK sends it with `client.beta.sessions.events.send`:

```python
client.beta.sessions.events.send(
    session_id=session.id,
    events=[{
        "type": "user.define_outcome",
        "description": "Build a DCF model for Costco in .xlsx",
        "rubric": {"type": "text", "content": RUBRIC},
        "max_iterations": 5,
    }],
)
```